**Q: Claude for Legal's corporate agents stop once the deal closes, don't they?**

They don't. The `corporate-legal` plugin in Anthropic's Claude for Legal has Integration Runbook, which produces a phased post-closing integration plan with consent tracking and weekly status. For the run-up to closing, Closing Checklist Driver tracks every condition, consent, document and filing that is blocking close.

```
/corporate-legal:closing-checklist
/corporate-legal:integration-management
```

The first command starts Closing Checklist Driver and the second starts Integration Runbook. A third agent, Data Room Watcher, is a scheduled agent rather than one with a slash command. It monitors the VDR (virtual data room) for new uploads and posts closing checklist status on schedule. All three produce drafts for attorney review.